# Migration note: replacing the fine-grained streaming beta header

Fine-grained tool streaming on the Claude API sends a tool's input to the client without server-side buffering or validation. It can be enabled in two ways: through the `fine-grained-tool-streaming-2025-05-14` beta header on the request, or through the `eager_input_streaming` field on an individual tool. The field is the replacement for the header.

The two settings interact as follows on a streaming request:

| `eager_input_streaming` on the tool | Header absent | Header sent |
|---|---|---|
| `true` | Fine-grained | Fine-grained |
| Unset | Buffered | Fine-grained |
| `false` | Buffered | Buffered |

"Buffered" means standard streaming: the API collects and validates each parameter value first, so a large parameter produces no output until Claude has written all of it. The header affects only tools that leave the field unset. A tool marked explicitly `false` stays buffered despite the header.

One situation forces the migration. The header cannot share a request with a computer use or browser use toolset entry, and the API rejects a request containing both. An application adding either toolset must stop sending the header.

To migrate:

1. List the user-defined tools that need fine-grained streaming.
2. Set `eager_input_streaming` to `true` on each of them.
3. Remove the beta header from the request.

After the header is gone, any tool without the field returns to buffered streaming, since the field is optional and omission means the standard behavior. Fine-grained tool streaming itself has stable status.